**Why was my first cached request to Claude Fable 5.2 more expensive than an uncached one? I expected caching to save money.**

Writing a prompt into the cache costs more than ordinary input, and the savings come when it is read back. On Claude Fable 5.2, base input is $8 per million tokens (MTok). A write to the 5-minute cache is $10 / MTok, and a write to the 1-hour cache is $16 / MTok. A cache read is just $0.20 / MTok.

Take a 500,000-token prompt as an example. Sent uncached, it costs $4 each time. Writing it to the 5-minute cache costs $5, or $8 for the 1-hour cache, and every later read of those tokens from the cache costs $0.10. These rates are specific to Claude Fable 5.2, since cache read pricing differs by model.